While cleaning old logs, Farid found dozens of entries from November 2026 in the job that gathers Claude-generated lesson handouts for his tutoring company's shared library. Each one was a 400 response with this message:

```
Invalid claude_gen_file_id format
```

His job was not at fault. Until December 11, 2026, a bug made the Compliance API's generated-file download and metadata endpoints reject IDs that begin with `claude_file_`, answering with exactly that error. An export made in that period could therefore miss files.

The December 28, 2026 release notes gave two ways to recover. Anyone who got the error and still has the IDs should retry them, which suits Farid because his logs recorded each ID. Anyone who didn't keep the IDs should export the chats again and download whichever files are missing.